**Questions and Answers on Planning a Zoom API Integration**

These answers reflect the `build-zoom-rest-api-app` skill in the Zoom plugin for Claude, published in `anthropics/knowledge-work-plugins`.

*Which topics does the skill consider most critical?*
It names three. The meeting lifecycle, meaning complete create, read, update and delete operations with webhook integration, is the most common task. Rate limiting is the most common production issue. API architecture is the foundation, and it spans base URLs and regional endpoints, `me` keyword rules, Meeting ID versus UUID double-encoding, ISO 8601 time formats (UTC versus local) and authentication for download URLs.

*How should a client page through long REST results?*
It should use `next_page_token`, the recommended approach. The `page_number` parameter is legacy and is being phased out.

*Where is Zoom's GraphQL API, and how does it paginate?*
GraphQL lives at `/v3/graphql`, not under `/v2/`. There is one endpoint, and pagination is cursor-based.

*Does a GraphQL query count as one call against rate limits?*
Not when it has multiple fields. Limits apply per field, and every field is treated as one REST equivalent.

*Do the general rate limits cover Zoom Phone?*
Zoom Phone has rate limits of its own. For a Phone integration, the skill lists the Phone endpoint reference first and then its rate limiting strategy document, noting the separate Phone limits.